The finance lead at a tenant-screening help line notices that API spend rose after the developer started having declined messages answered by a second Claude model. The developer had assumed that one user message meant one billed request.

The app uses client-side fallback, a beta middleware in the Claude SDKs that resends a refused Messages API request to the next model in a list. Every retry goes out as its own request, charged at the prices of the fallback model rather than the model first asked. In some cases the refused request is billed as well, and Anthropic's refusals and fallback pricing rules say when.

To forecast spend, record `response.model` on each reply, because it names the model that answered. The middleware also redeems fallback credit, so a cached conversation isn't billed as a second cache write. Where server-side fallback is available, it needs one request instead of two.